A platform administrator keeps a comparison sheet of the Claude models his teams might adopt. One column records whether each model works with the zero-retention option, and the rows for the two newer Sonnet models are blank. He has read that these models run automated safety checks, called classifiers, on every request, and he wonders whether that rules the option out.

It doesn't. Claude Sonnet 5.6 and Claude Sonnet 5.5 are both compatible with Zero Data Retention (ZDR). He can mark both rows as compatible. The additional safeguards on Sonnet 5.6, for dual-use biology research, cryptanalysis, and visual content, don't separate the two models on this point, so ZDR compatibility isn't a reason to choose one of them over the other.